In `infringement-triage`, a skill in the ip-legal plugin of Anthropic's claude-for-legal repository, two practice profile settings steer the result. The enforcement posture, which is aggressive, measured or conservative, shapes the routing suggestion that closes the triage: the suggestion should match that posture and the named approver for the relevant letter type. The profile's "registered in / enforce where" entry decides which circuit or jurisdiction test Claude applies by default.